The Slack × Claude Managed Agents bridge in Anthropic's claude-quickstarts adds two local safeguards around `slack_route_sig`, the route signature it deletes from session metadata after delivery. It remembers delivered sessions in memory, and it takes a per-session lock right after verifying the signature. These exist because the remote delete can fail and because two idle events for one session carry different event ids. Anyone forking the bridge should keep the verify call between the metadata read and the first Slack call, and keep the delete after the delivery.